Most workflow systems already need state management to track execution, so a Model Context Protocol (MCP) server wrapping one likely has a database or key-value store it can reuse. With it, the server can persist which internal identifier matches each task ID supplied by a client, retain the entry throughout the task's keepAlive duration (which affects how long results are retained), and look it up when status or results are requested. SEP-1686, the Tasks proposal from 2025-10-20 that is now a historical record, describes these duties as maintaining a task ID mapping and considers them typically minor beside the overall integration effort.